**Three metrics on one eval case**

An eval that measures pass/fail, quality and verbosity produces three numbers per case. While hill-climbing a Claude-powered app (`/claude-api hillclimb`), they are stored together, keyed by metric id, although a bare bool or number is also valid as the score. Reasoning from a judge-kind metric can optionally go in a second dict that reuses those ids. On the `results.jsonl` row, the scores live in `grade` and the reasoning in `explanation`:

```json
"grade": {"pass": 1, "quality": 7.2, "verbosity": 3.0},
"explanation": {"quality": "Cites two sources; balanced."}
```